**Troubleshooting: Tickets Routed by Claude Keep Changing Hands**

*Symptom:* Support agents report that tickets assigned by a Claude-based router often move to another queue or climb to a higher tier.

*Measure the movement first.* Two metrics describe it. The rerouting rate counts how often a ticket has to be reassigned after its initial routing; aim to stay under 10 percent, knowing that top-performing systems reach 5 percent or less. The escalation rate counts how often a ticket goes up to a higher support tier; the target is below 20 percent, and best-in-class systems manage 10 percent or less. For both, a lower figure points to more accurate initial routing.

*Check overall routing accuracy.* Divide the tickets that landed with the appropriate team or individual on the first try by the total number of tickets. Industry benchmarks commonly aim for 90 to 95 percent. The complexity of your support structure can move that range, so judge the result against the threshold set for your own system.

*Isolate the hard tickets.* Build a test set made of unusual or complex requests and score Claude's routing on it alone. Edge case accuracy should be at least 80 percent.

*Break the results down by customer group.* An overall average can hide uneven performance. Bias mitigation measures how fairly Claude routes across customer demographics, and it calls for regular audits of routing decisions. Accuracy should stay within 2–3 percent across all customer groups, so a wider gap is a miss on this criterion even if the overall figure meets its target.